ZDR eligibility applies to comparing Claude effort levels, with restrictions for Covered Models. The comparison sends one prompt at every level of effort, the setting for tokens spent on a response. Its status is stable on each of these platforms:

- Claude API
- Amazon Bedrock
- Amazon Bedrock (bedrock-runtime)
- Claude Platform on AWS
- Microsoft Foundry
- Claude Models on Google Cloud (Anthropic managed)
- Claude Models on Google Cloud (Google managed)